One account at a neighborhood diner never balances at month end, because the register software is not linked to anything else. The bookkeeper fixes it by hand every time. The month-end close in Claude for Small Business, run with `/close-month`, offers two commands for this case.

If the POS (point-of-sale) system has no connector linking it to Claude, the owner asks "connect my POS" or types `/build-connector`. Claude then reaches the POS through Zapier or builds a connector for it.

For the recurring manual fix, the owner asks "make this part of the close" or types `/build-agent`. The adjustment that the bookkeeper makes by hand becomes a saved step in next month's close.